**If my math-proof run dies on a usage limit, I assume I rerun the same slash command instead of telling Claude "continue"?**

That's correct. When a run of Anthropic's math-proof plugin for Claude Code stops, whether from an error, a closed terminal, a usage limit or Ctrl-C, you resume it by giving the same `/math-proof:…` line again in the same directory. A free-form message is not the way to resume. Repeating the command reloads the skill's instructions and permissions, and the run then continues from its run folder, using the settings it started with. This applies to both `/math-proof:solo` and `/math-proof:siege`.